**Q: If I call stop on a work item in a Claude API environment, it gets killed on the spot by default, doesn't it?**

Not by default. Stop Work, one of the Claude API's beta Environments Work endpoints, stops a work item by initiating either a graceful or a forced shutdown:

```
POST /v1/environments/{environment_id}/work/{work_id}/stop
```

The request object, `BetaSelfHostedWorkStopRequest`, has an optional boolean named `force`, and its default is false. Only when `force` is true does the work stop immediately without graceful shutdown:

```json
{"force": true}
```

Leaving `force` out therefore gives you the graceful path, and an immediate stop is something you request explicitly.